Virtual items, bundles, game key packages, item groups, regional pricing, and virtual currency along with its packages are all part of configuring a game's Xsolla catalog with the Xsolla AI Toolkit plugin for Claude. A single skill in that plugin sets up the catalog and also wires the full sell-side flow around it. That skill is named catalog-design.